`client.beta.sessions.threads.list(session.id)` is the Python SDK call that returns the threads of a Claude Managed Agents (beta) session, with the primary thread among them. This loop labels advisor threads by `agent.type` and all others by `agent.name`:

```python
for thread in client.beta.sessions.threads.list(session.id):
    agent = thread.agent
    label = agent.type if agent.type == "advisor" else agent.name
    print(f"[{label}] {thread.status}")
```

Without a filter, threads of every status come back. Adding `statuses[]` to the request restricts them; repeat it once per status, as in `?statuses[]=running&statuses[]=idle`.